**Q: Can someone show a working way to resend a prompt from a Claude Code mod after the user interrupts?**

Have your background job call a wrapper instead of `$.prompt.submit`. It saves refused or dropped text, and a `turn.complete` hook resubmits it:

```javascript
// Above register
let pendingText = null

async function submitPrompt($, text) {
  let reason
  try {
    const result = await $.prompt.submit({ text })
    reason = result?.drop ?? ''
  } catch (error) {
    reason = String(error?.message ?? error)
  }
  if (reason.includes('the session was stopped and nobody has sent input since') ||
      reason.includes('was removed from the queue before it ran')) {
    pendingText = text
  }
}

// Inside register
on('turn.complete', async ($, e, next) => {
  if (pendingText !== null) {
    const text = pendingText
    pendingText = null
    submitPrompt($, text)
  }
  return next(e)
})
```

Clearing `pendingText` before the retry stops a second run of the hook from submitting the same text. The hook skips `await` because it would otherwise stay open until the new turn starts. Other results and errors aren't retried.